**Agent scope and session scope**

Multiagent sessions in Claude Managed Agents (beta) draw settings from two places, and MCP access depends on both. A session is created against one agent, the lead, and every agent that works in the session gets a thread of its own, meaning a context-isolated event stream with its own conversation history.

In the Python SDK, the session begins like this:

```python
session = client.beta.sessions.create(
    agent=lead_agent.id,
    environment_id=environment.id,
)
```

From there, the lead delegates when it needs to. Its choices are the saved agents in its `subagents.predefined_agents` list and, unless they have been turned off, inline agents, which are defined at the moment work is handed out and never saved.

**What belongs to the agent.** MCP servers and tools are declared in each agent definition, so two agents in one session can have entirely different servers. An inline agent is the special case. Having no definition to declare anything in, it works with the servers and tools of the agent that the session runs.

**What belongs to the session.** Vault credentials are supplied through `vault_ids` when the session is created, and they apply to all threads. To authenticate MCP servers, you therefore collect every server that any agent uses, subagents included, and provide a vault credential for each one.

**Where the session changes an agent.** Agent configuration overrides, also given at session creation, can replace MCP servers for the agent that the session runs and for its `self` copies. A `self` copy is a copy of the lead that does delegated work because the lead listed `{"type": "self"}` as an entry. Agents that the lead references by ID are unaffected by these overrides.